A user who says "run the full onboarding flow", "onboard a new entity" or "set up a new account in TRES" is explicitly asking for the whole pipeline for a new entity, customer or account. In the TRES Finance plugin for Claude Code, requests for a single task are handled by dedicated skills instead. Only an explicit request for the complete pipeline is meant to trigger the tres-onboarding skill.